Pod-per-session routing and the standby pool are two parts of the Kubernetes tier in the Claude Cookbook recipe "Hosting your agent", which hosts a Python Claude Agent SDK agent. Routing follows the path gateway → Redis → pod, so each session (one conversation) has its own pod and therefore its own blast radius. The standby pool is a set of pre-warmed pods, kept so that new sessions do not pay cold-start latency.